Deciding what to connect first in Anthropic's Small Business plugin starts from the owner's biggest headache. That headache selects two categories of tool and one prove-value recipe to run. Which product fills a category depends only on what the owner already uses, since the plugin's `shared/connector-neutrality.md` rule means no vendor is ever recommended within a category. The table holding these pairings is the connector priority matrix in the `smb-onboard` skill's checklist.